**When the Helper script fails Claude Code's checks**

The **Helper script** on the Enterprise Admin Console's **Connection** page has to pass Claude Code's pre-run checks for the organization's connection to be used. If it fails them, Claude Code in the terminal doesn't use the organization's gateway or base URL. It uses the provider and credentials that are set on the computer instead, and it doesn't start if no provider is set. For a cloud provider without a base URL, the developer needs their own credentials. Running `/status` in Claude Code shows why the script didn't run.